**Finding where a Claude Code session receives cross-session messages**

To locate the inbox socket that a Claude Code session listens on for messages, there is one route for people and one for scripts. A person runs `/status` and reads the `Peer address` row, which shows the path after a `uds:` prefix. A hook or Bash command reads it from its environment, and even a `SessionStart` hook can do so in a session that began with messaging on, because the export precedes all hooks. That environment variable is named `CLAUDE_CODE_MESSAGING_SOCKET`.